Research, fund data, alternatives, planning, and meeting context are among the areas covered by a set of partner connectors that Anthropic announced in its changelog. There are eleven connectors in the set. Anyone looking for them can find them listed in the Claude connector directory, and they are also included in the plugin named Claude for Financial Advisors.